`blocked_domains` and `allowed_domains` are the two settings that restrict the web tools, `web_search` and `web_fetch`, in Claude Managed Agents. They sit alongside a simpler control that applies to every prebuilt tool in `agent_toolset_20260401`: the tools can be enabled all at once or configured individually with `enabled: true/false`. A per-tool entry in the toolset's `configs` list looks like this:

```json
{ "name": "web_search", "enabled": false }
```